After deleting a spend limit with the beta Spend Limits API of the Claude API, a caller learns which limit was deleted by reading `spend_limit_id` in the response. The same ID also appears under `id`, a deprecated field whose value never differs from `spend_limit_id`. The response is marked with `type: "spend_limit_deleted"`, and the object is named `SpendLimitDeleteResponse`.

```
DELETE /v1/organizations/spend_limits/{spend_limit_id}

type: "spend_limit_deleted"
spend_limit_id: string
```